Two people in a support team's Slack channel, a senior manager and a new hire, each ask Claude to pull from a connected tool. The manager is surprised that the new hire's request draws on exactly the same access as hers, since she assumed Claude was acting as whoever asked.

This is how Claude Tag behaves in a channel. Claude Tag, in beta on the Team and Enterprise plans, brings Claude into Slack, where members tag @Claude to delegate tasks. In a channel it works under its own identity, not as the person who tagged it, and its access is attached to that channel's scope. As the beta stands, Claude carries the channel's access no matter who is talking to it, so everyone in the channel gets the same capability.

When choosing what to connect, the Primary Owner or Owner should consider everyone in that channel.